A consultant delivers the same refactoring agent to two clients, one on Python and one on TypeScript, using the Claude Agent SDK. She wants each script to state up front how Claude's tool use is approved, so it doesn't depend on whatever settings files a machine has.

The permission mode, which controls tool approval globally, can be passed when the query is created. Python uses `permission_mode`, and TypeScript uses `permissionMode`. In `default`, calls needing approval that match no allow rule go to the `canUseTool` callback.

```python
import asyncio
from claude_agent_sdk import query, ClaudeAgentOptions


async def main():
    async for message in query(
        prompt="Help me refactor this code",
        options=ClaudeAgentOptions(permission_mode="default"),
    ):
        if hasattr(message, "result"):
            print(message.result)


asyncio.run(main())
```

```typescript
import { query } from "@anthropic-ai/claude-agent-sdk";

async function main() {
  for await (const message of query({
    prompt: "Help me refactor this code",
    options: { permissionMode: "default" }
  })) {
    if ("result" in message) {
      console.log(message.result);
    }
  }
}

main();
```